**Every tunnel route fails after one more was added**

If all MCP servers behind a Claude Enterprise MCP tunnel stop working right after a new route is added, check how many routes are configured. Going from 100 to 101 crosses the maximum. Past that number the tunnel client is unable to connect at all, which takes down the routes that worked earlier along with the new one. The cause is the 100-route limit of the tunnel client.